**No**, chosen in reply to the Claude Console's question about end users while Enterprise Frontier Safeguards (EFS) is selected, creates or selects the user profile that covers a whole application. This is how a Claude Platform application with no approved user profile gets one when the Console asks the question. The answer supplies a profile but not its approval: Anthropic has to approve the profile, and you wait for that.